**I'm taking the Claude Academy course on Claude with Google Cloud's Vertex AI and lost my notes. How was the example RAG prompt laid out? I vaguely remember the document coming first.**

The retrieved text comes last in that example. The course's prompt for retrieval-augmented generation (RAG), where a retrieved piece of a document is passed to Claude along with the question, has three parts in this order:

1. An instruction: "Answer the user's question about the financial document."
2. The user's question, wrapped in `<user_question>` tags.
3. The chunk retrieved from the vector database, wrapped in `<report>` tags.

In the example, the question is "How many bugs did engineers fix this year?" and the `<report>` tags hold the software engineering section of the document.